**How do I test whether my Claude Code plugin actually performs well? Is there something built in?**

Yes. Claude Code 2.1.269 added the `claude plugin eval` command. It runs a plugin's eval suite, meaning the set of evaluations for that plugin, against Claude Code and returns scored, reproducible results. The output comes in two forms: JSON and an HTML report. To see which options the command accepts, ask it for its help text:

```bash
claude plugin eval --help
```

The release note for 2.1.269 points to that help output for the details of using the command.